**The `claude/code_review` classifier in an Approvals rule**

Listing `claude/code_review` in a Claude Approvals policy rule keeps Code Review, the Claude Ship agent that reviews GitHub pull requests automatically, running on the files that the rule matches. Without it, automatic reviews normally stop on pull requests whose changed files are each under a directory with a policy file. One place to list it is the rule's `advisory` key. Approvals is in public beta on Team and Enterprise plans.

```yaml
# .claude/approvals.yml
version: 1
mode: observe
rules:
  - purpose: "A change takes two people, and Claude doesn't approve."
    paths: ["**"]
    verdict: { claude: comments, seats: 2 }
    advisory: [claude/code_review]
```